`prevent_destroy` is set on the key, the bucket, the bucket's settings and its policy in the Terraform file for a Claude Enterprise Frontier Safeguards (EFS) Amazon S3 bucket:

```hcl
lifecycle {
  prevent_destroy = true
}
```

Terraform therefore refuses any plan that deletes or replaces them, `terraform destroy` included, while their blocks remain in the file. Delete one of those blocks and the next apply destroys what it described. To keep the resources but stop managing them with Terraform, first run `terraform state rm` on each.